An accountant seconded to a deal team will sit across from a target company's finance chief. She wants to understand why profitability moved and how firm next year's numbers are.

The `dd-meeting-prep` skill, part of the private-equity plugin in Anthropic's anthropics/financial-services repository, supplies two sets of management questions for this.

Financial Deep-Dive looks at the accounts. It asks management to walk through the margin bridge, meaning what changed in margins and why. It also covers one-time or non-recurring items, capex (capital spending) split into maintenance versus growth, and working capital seasonality.

Forward Look turns to the future. It asks for a walk through next year's budget or plan, then asks, "What assumptions are you most/least confident in?" Its last question is, "What would need to go right/wrong to significantly beat/miss plan?"